Twenty-four tools appear in the listing of a Claude Marketplace plugin for exploring a codebase's structure and dependencies. Among them are `graph_stats`, `query_graph`, `shortest_path`, `graphify_callers`, `graphify_callees`, `graphify_trace`, `graphify_references`, `graphify_imports_exports`, `graphify_file_neighbors`, `graphify_rank_files`, `graphify_render_subgraph`, `graphify_expand`, `graphify_node`, `graphify_find` and `graphify_find_seeds`. The plugin that offers this set is Graphify, which connects Claude to a user's Graphify workspace and its indexed repositories.